`new List<ContentBlockParam> { ... }` is the form to write for `Content` when a `UserMessageParam` in the Claude API C# SDK is built from content blocks. `List<T>` requires `using System.Collections.Generic;`. Replacing it with a bare `Content = [...]` stops the build with error CS9174. Brackets remain correct for `MessageCreateParams.Messages` and for `SearchResultBlockParam.Content`.

```csharp
Messages =
[
    new UserMessageParam
    {
        Content = new List<ContentBlockParam>
        {
            new TextBlockParam { Text = "Summarize the trend." },
        },
    },
],
```